Calling `agents.update()` in Claude Managed Agents (beta) keeps the agent's ID and, when the update changes the agent, creates a new version under that ID. Who gets the new version depends on timing and pinning. Sessions created afterward use it, provided that they don't pin a version. Sessions that were created before the update keep the version they started with. The SDK sets the `managed-agents-2026-04-01` beta header on this call automatically.